The assistant for a florist's delivery service plans van routes with the shop's own slow function. Its developer can already post chat text to the agent, and assumes that handing back the finished route needs some other endpoint.

In Claude Managed Agents (beta, `managed-agents-2026-04-01`), one Python call does both jobs: `client.beta.sessions.events.send(session_id, events=[...])`. The event's `type` tells the two apart, and each event carries `content` as a list of text blocks.

```python
# A message from the user
client.beta.sessions.events.send(
    session_id,
    events=[{"type": "user.message", "content": [{"type": "text", "text": text}]}],
)

# The result of a custom tool
client.beta.sessions.events.send(
    session_id,
    events=[
        {
            "type": "user.custom_tool_result",
            "custom_tool_use_id": call_id,
            "content": [{"type": "text", "text": text}],
            "is_error": False,
        },
    ],
)
```

Here `call_id` is the `id` of the `agent.custom_tool_use` event that requested the route. With async tools turned on, the message can go out while the route is still being computed.